**How to write a companion README for a plugin slash command**

These steps follow the README template in the command-development skill of the plugin-dev plugin (anthropics/claude-plugins-official), which says that Claude Code slash commands should have companion README files.

1. Begin with the command name and a brief description of what it does.
2. Under Installation, name the plugin that contains the command and show how to install it:

```
/plugin install plugin-name
```

3. Add Usage with the basic invocation, `/command-name [arg1] [arg2]`, then Arguments, marking each one as required or optional with its default.
4. Write Examples. The template includes one basic case and one advanced case.
5. Under Configuration, point to the optional file `.claude/command-name.local.md`. Its settings are YAML frontmatter, a block of keys and values between `---` lines:

```markdown
---
default_arg: value
enable_feature: true
---
```

6. List Requirements, meaning the tools that the command depends on.
7. Fill in Troubleshooting. The template covers two issues. When a command is not found, the reader should ensure the plugin is installed and enabled. When permission is denied, the reader should check file permissions and the allowed-tools setting, the frontmatter field that limits which tools the command can use.
8. Close with Contributing, License and Support.

While drafting, follow the style that the skill recommends. Keep the text clear and concise, with no unnecessary words. Prefer active voice, writing "Run the command" rather than "The command can be run". Use the same terms throughout, format with headings, lists and code blocks, and assume that the reader is a beginner.